Anthropic's article "How to evaluate new models" identifies four practices among the six teams it studied (Optiver, Rogo, Deloitte, Walleye Capital, Factory, and Box). First, the teams build evals, their own tests of a model, from real work. Second, they run every effort setting, the control over how much a model reasons before answering. Third, they score speed, cost, and consistency next to accuracy. Fourth, they keep checking the eval itself.